**Why a custom tool call may still refuse a running result**

Three checks help when a call to a custom tool can't be left running in the Claude API. Did code written by Claude issue the call through programmatic tool calling? Has the tool's definition been dropped from the request? Does the result contain `tool_reference` blocks? A yes to any of them means that the call can't be async, so it can't be answered with `status: "running"` and finished later. Removing the definition of a tool after an async call, even one that has ended, makes later requests return a 400 error.